**Comparison: a model upgrade versus production monitoring**

Of the four occasions in the run pattern of the commerce-evals skill (commerce-builder plugin for Claude Code, repository anthropics/commerce-agents), two are tied to edits of a shopping or merchant agent: every merge, and work on one flow. The other two, picking or upgrading a model and running in production, are compared here. Like the first pair, each has its own input and its own deciding signal.

| | Choosing or upgrading a model | In production |
|---|---|---|
| Trigger | A choice or upgrade in commerce-architecture's model fields | The agent is serving live traffic |
| What runs | Everything | A judged sample of live traffic |
| Measured against | The suite's cases | The same rubrics as the suite |
| What decides | The two failure sets side by side | Trend per dimension |

A failure set is the list of cases that failed in a run. For a model decision, the full suite produces one such list per model, and the team reads the two together. The skill advises diffing failure sets in general and treats a one-point move in the topline score between live runs as noise, so a small change in the headline number does not settle the choice.

Production relies on the judge. A rubric is one PASS condition and one FAIL condition, and the judge makes one call per dimension, such as budget respected, no invented availability, or trade-off stated. Sampled live traffic is scored with those same rubrics, and the team watches how each dimension moves over time.